**Checking the exact impact of one TRES Finance rollup rule**

Suppose a user already has a specific rollup rule in TRES Finance and asks "what would this rule match", or wants submitted or pending rules reviewed. The discovery skill, tres-rollup-rules, is not the tool for that; its routing passes such requests on. Exact-impact calculation for a single already-specified rule, and prompts like "review this specific rule", go to another skill in the same TRES Finance plugin for Claude Code, named tres-rollup-review.